A chat command built for the operators of a wedding-planning assistant replies "available" when asked about the team's Amazon S3 bucket. Nobody can find that word in the Claude Console, and the operators think the bot is wrong.

The bot is echoing `status.type` from the Admin API, which uses its own names for customer-owned buckets under Enterprise Frontier Safeguards (EFS, in beta). The developer can translate them:

| `status.type` | Claude Console | Meaning |
| --- | --- | --- |
| `pending_configuration` | Needs setup | Registered but not activated yet |
| `available` | Ready | Activated, used by no workspace |
| `active` | Active | One or more workspaces are set to use it |
| `draining` | Draining | Used before by at least one workspace, used by none now |

So the operators' bucket is **Ready**: activated and unused. For `draining`, the bot should add that the bucket and Anthropic's access to it must be kept.